**Q: Can one Claude Code session send structured agent team messages to an unrelated session in another terminal?**

It can't. Cross-session messaging, the Claude Code feature that lets Claude in one session write to another of your sessions, carries only plain text. The structured protocol messages that agent teams use stay within the team.

The overlap can be confusing because the `SendMessage` tool serves subagents and agent-team teammates as well as separate sessions. Across sessions, though, a message is a piece of text that one Claude writes to another, never the sender's conversation history or files. If you want a whole conversation or its context to move, resume that session instead. For a finding or a decision, ask Claude to explain it to the other session, and Claude writes the text itself.